**Q: My Zoom Windows Meeting SDK app joins the meeting but gets zero video frames. I suspect call order: raw recording has to start first, with a short pause before I subscribe. Am I on the right track?**

Yes. For the case where no raw video frames arrive, the troubleshooting checklist in the Zoom plugin's raw video capture guide (Anthropic's knowledge-work-plugins repository) opens with those two checks. First, confirm that `StartRawRecording()` or `StartRawLiveStream()` was called before subscribing. These correspond to the SDK's two routes to raw data, raw recording and raw streaming. Second, confirm that the code waited about 500 ms after starting before it subscribed. If both hold and frames are still missing, move on to the user ID, the data type, the renderer delegate and permissions.